**Finding a Grafana datasource by UID or name**

Looking up a Grafana datasource by name is deprecated, so the grafana-api skill reference in Anthropic's claude-tag-plugins repository advises the UID path, `GET /api/datasources/uid/{uid}`. A caller that still uses `GET /api/datasources/name/{name}` has to URL-encode the name. With datasource read permission, the `uid` of every datasource is available in the full listing, along with its `name`, `type`, `url` and `isDefault`. That listing comes from `GET /api/datasources`.